**How to send a base64 image to Claude in Python**

Base64 encoding represents an image's bytes as a text string, which lets the picture travel inside the request body. This guide sends such an image to `claude-opus-5-6` through the Messages API with the Anthropic Python SDK.

1. Store the encoded image and its media type in variables.
2. Build a user message whose `content` is a list of blocks.
3. Add an `image` block whose `source` has `type` set to `base64`, plus `media_type` and `data`.
4. Follow it with a `text` block that holds the request.

```python
import anthropic

image1_data = "iVBORw0KGgoAAAANSUhEUgAAAAEAAAABCAIAAACQd1PeAAAADElEQVR4nGP4z8AAAAMBAQDJ/pLvAAAAAElFTkSuQmCC"

client = anthropic.Anthropic()
message = client.messages.create(
    model="claude-opus-5-6",
    max_tokens=1024,
    messages=[
        {
            "role": "user",
            "content": [
                {
                    "type": "image",
                    "source": {
                        "type": "base64",
                        "media_type": "image/png",
                        "data": image1_data,
                    },
                },
                {"type": "text", "text": "Describe this image."},
            ],
        }
    ],
)
print(message)
```

The picture occupies the first slot in the list on purpose. Image-then-text is the preferred structure for vision prompts, although text-first and mixed orders still perform well.

This source type is also the required one on certain platforms. Amazon Bedrock, including bedrock-runtime, accepts only base64 image sources, and so does Claude Models on Google Cloud (Google managed). Neither URL references nor Files API identifiers can be used there.

Size limits are tighter on those platforms. Both Amazon Bedrock variants cap each image at 5 MB, measured in its base64-encoded form, and they have a lower total request size. The Google managed offering has a request size limit below that of the Claude API.